A team lead inherits a helper agent that Claude Code won't start, and he wants to know which of its listed tools is at fault. The "Agent would be spawned with zero tools" message answers that, because it sorts the failed entries of the subagent's `tools` list into three groups:

* **Unrecognized**: no tool has that name, usually because of a typo like `Grpe` for `Grep`.
* **Not available to subagents**: the tool is real, but subagents can't use it. Tools that only foreground subagents keep land here when the subagent would run in the background, which is the default.
* **Matched no tools in this session**: the entry is valid, yet nothing matches it now. Examples are `mcp__github__*` without a connected GitHub MCP server, and `Agent` for a subagent at the depth limit.

He reads the group each entry falls under, then corrects or removes that entry.